**Q: Which percentiles does the Data Analyst plugin's statistical-analysis skill suggest reporting, and what does each one stand for?**

Anthropic's statistical-analysis skill recommends eight percentiles, on the grounds that they tell a richer story than the mean alone. Each has a business reading:

```
p1:   Bottom 1% (floor / minimum typical value)
p5:   Low end of normal range
p25:  First quartile
p50:  Median (typical user)
p75:  Third quartile
p90:  Top 10% / power users
p95:  High end of normal range
p99:  Top 1% / extreme users
```

In this scheme p5 and p95 mark the two ends of the normal range, and p50 represents the typical user. Power users appear at p90 and extreme users at p99, while p1 marks the floor. The skill is part of the Data Analyst plugin in Anthropic's knowledge-work-plugins repository.